**Q: What data does the portfolio-rebalance-review skill in Claude for Financial Advisors pull first?**

Step 1 of the skill in Anthropic's plugin, "Pull Performance & Holdings", queries the household's connected portfolio platform for five groups of data:

- Accounts with their registrations (taxable, IRA, Roth, 401k, trust) and market values.
- Holdings with quantity, market value, cost basis and unrealized gain/loss.
- Performance for QTD/YTD/1yr/3yr (quarter to date, year to date, one year and three years) versus the assigned benchmark, net of fees.
- The assigned model/target allocation and cash balances.
- Recent flows, meaning contributions, distributions and RMD (required minimum distribution) status.

Claude confirms which household is meant before it runs any of these queries.